# Migration note: moving a preview renderer from Go to Python

A team that displays live agent text from Claude Managed Agents (beta, header `managed-agents-2026-04-01`) is rewriting its Go client in Python. One responsibility shifts from the SDK to the application during the move.

**What carries over.** Event deltas arrive as one `event_start`, which announces an upcoming event, followed by `event_delta` fragments that each extend a content block. Every SDK that supports event deltas ships an accumulator helper that tracks which block a fragment belongs to. Go and C# call that field `Index`, and the other languages call it `index`.

**What changes.** The Go helper also files each growing preview under the event's `ID`, as the Java, Ruby, and C# helpers do. The Python helper leaves that to the caller, and so do the TypeScript and PHP helpers. The Python port therefore needs its own dictionary from event ID to snapshot.

`accumulate_managed_agents_event` takes the previous snapshot and the new event, and folds them into an `agent.message` snapshot:

```python
previews: dict[str, BetaManagedAgentsAgentMessageEvent] = {}

for event in stream:
    match event.type:
        case "event_start":
            snapshot = accumulate_managed_agents_event(None, event)
            if snapshot is not None:
                previews[event.event.id] = snapshot
        case "event_delta":
            preview = accumulate_managed_agents_event(
                previews.get(event.event_id), event
            )
            if preview is not None:
                previews[event.event_id] = preview
                text = "".join(block.text for block in preview.content)
                print(text)
```

Here `stream` is a session stream opened with `event_deltas=["agent.message"]`. The key comes from a different attribute in each branch: `event.event.id` on a start and `event.event_id` on a delta. Both branches check for `None` before writing to the dictionary. The excerpt covers only accumulation. A snapshot is temporary, and the complete buffered `agent.message` event replaces it when it arrives.